A small nonprofit wants a Claude agent to process volunteer expense claims. The treasurer insists on personally releasing every reimbursement. The developer's first attempt gives the agent the bank transfer tool and adds a stern prompt line telling it to leave that tool alone.

Anthropic recommends a different setup for an agent that must never pay, and it comes down to the tool list. Provide a tool that requests or queues a payment for a person to release. Provide no tool that is able to move money.

This pairs with Anthropic's "Payments, account numbers, and financial records" system prompt block, which tells Claude to prepare the request and leave the release to a person. Because that block only guides Claude and enforces nothing, removing the transfer tool is what keeps payment with the treasurer. The queuing tool gives Claude a place to put each prepared reimbursement.